A cleanup script at a publishing house removes stale Claude projects every quarter. After one run, an editor asks for a deleted outline back, along with an old chat that had aged out on its own. The script's author searches for a way to fetch either one.

Neither is available. The Compliance API does not include content that the organization's retention policy has removed, and it does not include content hard-deleted through the Compliance API. A hard delete, issued by whoever calls the `DELETE` endpoint, is permanent and has no recovery window.

The fix applies to future runs. Before any workflow issues a hard delete, it should retrieve the target content and archive it. Chat, file and project content follows the organization's claude.ai retention policy unless a user deletes it sooner, so chat and file content worth keeping longer must be exported before that window expires.